`client.organization.api_keys.list()` lists API keys through the Claude Admin API in the Python SDK. Passing `status="active"` together with a `workspace_id` narrows the result to the active keys in that workspace, and `limit` sets the page size. Every returned key has an `id`, a `name`, and a `status`.

```python
client = anthropic.Anthropic()

api_keys = client.organization.api_keys.list(
    limit=10, status="active", workspace_id="wrkspc_01JwQvzr7rXLA5AGx3HKfFUJ"
)

for api_key in api_keys:
    print(f"{api_key.id}: {api_key.name} ({api_key.status})")
```